A math instructor has seen students click a help button over and over until the whole solution appears. He wants hints available, but only after a student has said how they are thinking about the problem.

Pensive's platform, an AI teaching assistant built on Claude, has AI policy settings that the instructor controls. Co-founder Yoonseok Yang said, “Instructors can require students to explain their thought process before getting hints.” The rule applies when the instructor enables it. Yang described what happens then: “If students press the hint button repeatedly without explaining their approach, Claude insists they show their work first.” Pensive's Claude case study says this helps students develop critical thinking, a key concern for educators adopting AI tools. Yang named no version for this behavior; the case study mentions Claude 3.5 Sonnet and Claude 3.7 Sonnet.